A backend developer at a recipe website wants to score how alike two dish descriptions are. He has an embedding, a vector of floating point numbers representing a text, from Voyage AI for each description, and he is about to write a full cosine similarity function to compare them.

He can write less than that. According to the Voyage AI embeddings guide in the Claude Cookbooks, Voyage embeddings are normalized to length 1, which makes the cosine similarity between two of them essentially the same as their dot product. A single NumPy call gives the score, with `embd1` and `embd2` holding the two vectors:

```python
import numpy as np

similarity = np.dot(embd1, embd2)
# Voyage embeddings are normalized to length 1, therefore cosine similarity
# is the same as dot-product.
```

The shortcut rests on that length-1 normalization, which the guide states for Voyage embeddings.